Anthropic carries out its assessment of privacy law with a particular setting in mind: artificial intelligence and large language models. The company calls this context unique. Both inputs to its approach to data privacy and security, namely worldwide privacy laws and regulations and the needs of its customers, are evaluated within that context of AI and large language models.